**Q: Our skills are in a private GitHub repo. Is there a special skills credential I need to set up for Claude Managed Agents?**

There's no separate credential for skills. Claude Managed Agents (beta) uses the personal access token flow that applies to any repository mount. Put the token in the `authorization_token` field of the session's `github_repository` resource, and make sure it has access to the private repository. Java and PHP spell the field `authorizationToken`, while C# and Go use `AuthorizationToken`. In Python, the resource entry looks like this:

```python
{
    "type": "github_repository",
    "url": "https://github.com/org/repo",
    "authorization_token": "ghp_your_github_token",
}
```

The root `.claude/skills` directory is then scanned when the session starts.